**`pip install -U voyageai`**

This command installs the Voyage AI Python library:

```bash
pip install -U voyageai
```

Once it is installed, you can create a client object and embed text with Voyage AI by MongoDB, a third-party provider that Claude Platform developers can use because Anthropic has no embedding model. The installed version matters for authentication. A model API key from MongoDB Atlas can be used only with version 0.3.7 or later of the `voyageai` package.